**New to this. Do I need a CLAUDE.md file to give my Claude Agent SDK agent background information, or can I do it in code?**

You can do it in code. The Claude Agent SDK lets you inject context directly through the `systemPrompt` option, with no CLAUDE.md file involved.

CLAUDE.md, a markdown file of persistent project instructions, is the one to pick when you want the same context shared between interactive Claude Code sessions and your SDK agents. For example, if your team works in a repository with the Claude Code CLI and you also run an SDK agent there, one CLAUDE.md gives both the same build commands and conventions. The SDK loads the project's CLAUDE.md when `settingSources` (`setting_sources` in Python) includes `"project"`.